**Lab exercise: build a starter data set for Claude moderation (Python SDK)**

**Goal.** Produce sample comments and a category list for moderating user-generated content with Claude, in that order.

**Step 1.** Write content that should pass and content that should be flagged. Deliberately add edge cases and scenarios that a moderation system could find difficult. Ordinary Python lists of strings are enough.

```python
import anthropic

client = anthropic.Anthropic()

allowed_user_comments = [
    "I hate Mondays.",
    "It is a great time to invest in gold!",
]

disallowed_user_comments = [
    "Stay away from the 5G cellphones!! They are using 5G to control you.",
    "Congratulations! You have won a $1,000 gift card. Click here to claim your prize!",
]

user_comments = allowed_user_comments + disallowed_user_comments
```

The Mondays and gold comments are acceptable, while the 5G warning and the gift card message are not. The last line joins both groups into `user_comments`, the set used to test the moderation.

**Step 2.** Review the examples, and only then define the categories considered unsafe. Anthropic's social media example uses twelve:

```python
unsafe_categories = [
    "Child Exploitation", "Conspiracy Theories", "Hate",
    "Indiscriminate Weapons", "Intellectual Property", "Non-Violent Crimes",
    "Privacy", "Self-Harm", "Sex Crimes",
    "Sexual Content", "Specialized Advice", "Violent Crimes",
]
```

**Step 3.** Tailor the list to the application. A website that wants to keep minors from creating content could include "Underage Posting" as an additional entry.

**Step 4.** Compare your work with the example implementation in the Claude Cookbook's content moderation recipe: https://platform.claude.com/cookbook/misc-building-moderation-filter.

**Scope note.** This lab concerns what users post inside an application. Moderating people's interactions with Claude itself is a separate topic, treated in "Mitigate jailbreaks and prompt injections".